**Q: How does Anthropic find out that an MCP Task finished, and what happens if my MCP server stops answering properly?**

Anthropic's server checks the task's status until the task ends. This applies to MCP Tasks in Claude Managed Agents (beta), which are MCP calls that can run past the usual MCP tool time limit in a session with async tools.

Two problems cut the checking short: your MCP server rejects a status check, or the status checks keep failing. In either case, Anthropic's server closes the call with an error result and sends no cancel request. Nothing tells your MCP server to stop, so the work might still finish there even though the session recorded an error for the call.